Building, launching and analyzing a messaging program can be done through plain-language descriptions given to an AI assistant such as Claude. That is the claim made in the Claude marketplace listing for the Attentive MCP server, the connection between a marketer's Attentive account and the assistant. What a given marketer can actually use varies, because available channels and features are set by that marketer's Attentive account and its enabled capabilities.